Priya is the only AI governance lawyer at a logistics company. Over six months she has signed off on a stack of assessments and vendor reviews, and she suspects the company's written AI rules no longer match what teams actually do.

The policy-monitor skill is built for this. It belongs to the ai-governance-legal plugin in Anthropic's claude-for-legal GitHub repository, and its job is to keep a company's AI policy current with its practice. It works in two ways. One is a weekly sweep of saved AI impact assessments (AIAs), triage results and vendor reviews, looking for policy drift, meaning places where practice has moved and the policy has not. The other is a direct query about a proposed new AI practice. Priya's backlog calls for the sweep, while a team's next new idea would call for the direct query.